On Friday afternoon, the product owner of a gardening-advice app received a spreadsheet from a developer: forty test questions, a scoring guide, and a pass rate for the app's Claude-generated answers. She had seen none of it before. Half the questions were about orchids, while her customers mostly grow vegetables, so she set the number aside.

The developer had built an eval, which is a set of input examples, a way to run the Claude-powered app on each one, and a way to grade each output. It lacked two sign-offs. The person who relies on the eval should review the inputs and agree that they are the cases that matter, then review the grading method and agree that it measures the right thing. Plausible-looking inputs and a sensible-looking rubric produced without that review give an eval that nobody trusts. Pause at both points and wait for approval.